**Tunnel OAuth configuration: values outside Claude's saved metadata**

A Tunnel OAuth configuration holds the issuer and endpoints for an MCP tunnel connector in Claude Enterprise, and Claude's saved copy of OAuth metadata has no effect on those values. Edits to the metadata documents themselves behave differently. You can't clear the saved copy, so an edited document applies only when Claude reads the metadata again at a sign-in. Waiting for that read is the only remedy.